Governance and compliance requirements are maintained in an agentic coding tool through two features: role-based access controls and comprehensive audit trails. Flexibility without giving up security standards comes from integration with secure cloud enterprise AI deployments, with Amazon Bedrock and Google Vertex AI as named examples. Anthropic makes both statements in its Code Modernization Playbook, where security by design is a criterion for choosing a solution.